The lifetime of a message thread, the beta Claude Messages API feature that holds a conversation on the server, is chosen by the API and cannot be configured by you. It is set anew whenever a response is stored. Expect expiry 5 minutes after the most recent stored response, and be ready for an earlier end, because threads are best-effort. A longer period is possible, capped at 1 hour and potentially different for each response, but do not depend on it. Every thread is deleted no more than 1 hour after its last use.